**Sizing exercise: a screenshot, a spreadsheet and a pasted transcript**

A help-desk tool built on the Claude API accepts three kinds of attachment. Each calls for a different treatment before the request is sent.

*The screenshot.* Claude tokenizes vision inputs, meaning images and PDFs, by pixel area: roughly one token for each 28×28 patch, or 784 pixels.

- 1280×720 is 921,600 pixels, and 921,600 ÷ 784 is about 1,176 tokens.
- 640×360 is 230,400 pixels, or about 294 tokens.

Cost follows resolution and ignores information content, so a nearly blank screenshot costs as much as a dense one of equal size. Downscale to what the task needs before sending. 1280×720 is a safe default, capping an image near 1,200 tokens. This is the current formula, and it should be verified in the Vision docs.

*The spreadsheet.* The user wants a total from a large table. Use the Files API with code execution: the file is mounted, Claude computes in the sandbox, and only the answer enters context. If there were nothing to extract or compute, the table should not go this way, because the round-trip only adds tokens and sandbox container time bills hourly beyond a free allowance.

*The transcript.* Pasted text has no size limit, so the token-counting endpoint serves as an ingestion gate. Count first. Then truncate an oversize payload, summarize it, or route it to the Files API.

*One limit on counting.* The token-counting endpoint rejects server tools. To size a full request that includes one, such as tool search, make a real call with `max_tokens: 1` and read its billed input. That is a paid model call, though a very small one.